Version 0.16.x and older releases of self-hosted Claude Managed Agents come with three extra constraints as rollback targets. After a redeploy, sessions that the new release served can fail or end, and their `/workspace` files can be lost. These releases don't start if `limits.max_event_read_bytes` or `limits.max_model_request_bytes` is set, so leave both out of the old files. Finally, if sandboxes run on Google Kubernetes Engine (GKE), go back only while the cluster is still on GKE 1.35, whether you redeploy or restore.